Two engineers on a freight-dispatch assistant disagree. One wants the last twenty exchanges preserved after every summary so that dispatchers lose nothing; the other says two would do.

Both positions have a cost under keep-tail compaction, the beta Claude Platform approach (header `compact-2026-09-04`) that summarizes older turns and sends recent ones after the summary word for word. A kept turn goes back to Claude at full length. Twenty kept exchanges are twenty exchanges still occupying space in the next request, so the compaction frees less room than it would with two. A short tail frees more room, but more of the conversation then exists only as summary.

No API parameter settles the number, because the application chooses the cut point itself. The team can decide by asking how many recent exchanges dispatchers need in their exact wording, and keep that many.